**`DefaultAioHttpClient()` in `anthropic` 1.x**

`DefaultAioHttpClient()` is the aiohttp-based HTTP client offered by the `anthropic` Python SDK. In version 1.x the aiohttp transport it depends on ships inside the SDK, and the `aiohttp` extra installs nothing except `aiohttp`. A dependency list for a project using this client can therefore be as short as:

```text
anthropic[aiohttp]>=1,<2
```

An `httpx-aiohttp` pin can be deleted if its only job was to make `DefaultAioHttpClient()` work.